# Design note: what running a component yourself changes on Claude Platform

Several parts of a Claude application can operate in the developer's own environment. The effect on eligibility for zero data retention (ZDR) and HIPAA readiness differs from one component to the next. ZDR has two forms, Legacy ZDR and Enterprise Frontier Safeguards (EFS) ZDR, which is in beta. HIPAA readiness is the arrangement for organizations that handle protected health information (PHI).

**Client-side tools.** On `/v1/messages`, the `bash` and `text_editor` tools run in your environment, and the `memory` tool keeps its storage on the client side, where you control data retention. All three are eligible for Legacy ZDR, EFS ZDR and HIPAA readiness.

**Self-hosted Managed Agents.** Self-hosting buys much less here. Claude Managed Agents (`/v1/agents`, `/v1/sessions`, `/v1/environments`) is not ZDR eligible, with the single exception of self-hosted Managed Agents under Legacy ZDR. The exception does not name EFS ZDR, and it has no HIPAA counterpart: Managed Agents and all of its sub-features are ineligible for HIPAA readiness.

**Telemetry.** With OpenTelemetry export, SDK spans travel directly from your environment to your exporter. A span has the same ZDR eligibility as the feature that produces it. The export is not HIPAA eligible, though HIPAA organizations can export metadata. Once delivered, the data is held outside Anthropic by the service you chose, and that service's retention and access controls apply.

| Component | ZDR | HIPAA readiness |
| --- | --- | --- |
| `bash`, `text_editor`, `memory` | Legacy and EFS | Eligible |
| Self-hosted Managed Agents | Legacy only | Not eligible |
| OpenTelemetry export | Follows the producing feature | Not eligible; metadata can be exported |